**My understanding is that /rewind in Claude Code never undoes anything a shell command did. Is that right?**

Only partly. What matters is whether Claude edited the file with its file editing tools during the conversation.

If a file was changed only by shell commands Claude ran, `/rewind` does not roll it back. A package install is the typical case.

If Claude has edited a file with its file editing tools in your conversation, then rolling back also undoes the changes shell commands make to that file afterward. Suppose Claude edits a source file directly and later runs a shell command that modifies the same file. When you run `/rewind`, pick the prompt that produced the change, and choose Restore code and conversation, the shell command's later change is undone too.